The Admin API works differently on two cloud platforms: Claude Platform on AWS and Claude Models on Google Cloud (Anthropic managed). Requests there go to the platform's own base URL, and on Google Cloud that is the organization-level base URL. Authentication uses the platform's credentials in place of the usual Admin API credentials, such as a Console Admin API key or an `org:admin` access token.